Claude Viewer is the display name of `roles/claude.viewer`, the narrowest predefined IAM role in Claude Models on Google Cloud (Anthropic managed). It contains every `get` and `list` permission on workspace resources, and it is read-only. You grant it on the Google Cloud project. Actions such as sending messages or counting tokens are not part of it; they begin with the next role up, `roles/claude.user`.